**Q: Can one Claude Code hook check both where a file is going and whether the text has secrets in it?**

The plugin-dev hook migration guide does this with a prompt hook, which an LLM evaluates, using the matcher `"Write|Edit"`:

```json
{
  "PreToolUse": [
    {
      "matcher": "Write|Edit",
      "hooks": [
        {
          "type": "prompt",
          "prompt": "File path: $TOOL_INPUT.file_path. Content preview: $TOOL_INPUT.content (first 200 chars). Verify: 1) Not system directories (/etc, /sys, /usr) 2) Not credentials (.env, tokens, secrets) 3) No path traversal 4) Content doesn't expose secrets. Return 'approve' or 'deny'."
        }
      ]
    }
  ]
}
```

The prompt inserts `$TOOL_INPUT.file_path` and a preview of `$TOOL_INPUT.content`, described as the first 200 chars. It asks for four checks covering system directories, credentials, path traversal and exposed secrets, then a verdict of 'approve' or 'deny'. According to the guide, this version considers content, handles symlinks and edge cases, and can detect secrets in content.